Fatima is preparing to publish a Claude Code plugin and wants deeper reading on testing her shortcuts, documenting them and getting them ready for a marketplace. She asks which detailed documents exist and how long they are.

The command-development skill in the plugin-dev toolkit has seven reference files on slash commands:

- frontmatter-reference.md (~1,200 words)
- plugin-features-reference.md (~1,800 words)
- interactive-commands.md (~2,500 words)
- advanced-workflows.md (~1,700 words)
- testing-strategies.md (~2,200 words)
- documentation-patterns.md (~2,000 words)
- marketplace-considerations.md (~2,200 words)

The longest is interactive-commands.md and the shortest is frontmatter-reference.md. Going by the names, testing-strategies.md, documentation-patterns.md and marketplace-considerations.md line up with Fatima's three interests. These files are the skill's detailed specifications, and Claude loads them as needed based on the task.